A freshly installed self-hosted Claude Managed Agents server can execute agent-written scripts in its own process, with no sandbox (an isolated container, VM, or similar workspace) around them. Hardening your sandboxes does not change where these scripts run, because they run outside any sandbox. The capability is on by default, which is why an operator needs to review how it works on the server. Its name is dynamic workflows.